Mei, a junior engineer, read a review comment on her pull request, decided the code was fine as written, and marked the conversation resolved. The **Claude Approvals** check still doesn't pass. She has reopened and resolved the thread twice more with the same result.

Claude Approvals is the GitHub check that reports who still has to approve a pull request. When it doesn't pass after a review thread is resolved, the place to look is the `findings` list in the Approvals policy. Mei should check whether that list names her.

She has two ways to close the finding. She can push a fix that addresses it, or she can ask someone who is on the `findings` list to resolve the thread. If her tech lead is named there, for example, he is the person to ask.